An unmatched combination of quality, speed, and price was one customer's verdict on Claude 3 Haiku with tool use, reached after running its own benchmarks on the model. That customer relied on Claude for data extraction inside its cloud platform. The assessment, published in Anthropic's announcement of May 30, 2024, came from Faisal Ilaiwi, Co-Founder of the browser automation platform Intuned.